**cognee-digest**

`cognee-digest`, included in the Cognee Memory plugin for Claude Code, produces a digest spanning multiple days of the user's own coding-agent sessions. The digest reports the sessions per day and per project, the most-edited files, and every lesson that Cognee distilled into the knowledge graph during the window it covers.